Publishing a new skill version for Claude Tag happens in admin settings. A skill is a set of reusable instructions for working with a specific tool or following a specific process. Claude can't publish a new version of one from inside a Slack thread, so asking it to do so in conversation won't release the update.